**We drive two separate browsers. Plan: declare the toolset twice with different names and pick one through `tool_choice`. Will that work?**

No, each part of that plan returns `invalid_request_error` from the Claude API. A Messages API request can contain only one browser use tool entry, and the entry takes no `name`:

```json
{ "type": "browser_toolset_20260801" }
```

The name `browser` is also unavailable to your own tools, so rename any custom tool that uses it. As for selection, a `tool_choice` of type `tool` cannot name `browser`, and it cannot name a member tool (one of the individual actions such as `navigate` or `screenshot`) either. All of these checks happen before Claude runs, so you get no model output from such a request.